**Q: We're generating design variants in Fusion with Claude for Manufacturing. After a parameter change, how do we know the model rebuilt properly, and what happens to a variant that didn't?**

The plugin's CAD adapter reference makes each timeline item's `healthState` the regeneration test. After a parameter change, the items on the Fusion timeline are checked, and any item that is not healthy makes that variant a failed variant. A failed variant is recorded as failed and is never measured. The Fusion connector has no read command for regeneration health, so the check is done with a script run with `readOnly: true`, the flag the reference calls for on every inspection call.